Priya maintains the test suite for an agent that helps a veterinary clinic schedule visits. One test checks that the lookup tool is marked as not changing anything. The team is about to upgrade the `mcp` package from 1.x to 2.x, and she wonders whether her assertion will survive.

It needs an edit. On the Python Agent SDK's `ToolAnnotations` class, which stores behavioral hints for a tool, the attribute used to read a hint back must match the installed `mcp` version:

```python
from claude_agent_sdk import ToolAnnotations

hints = ToolAnnotations(readOnlyHint=True, maxResultSizeChars=100000)

# On mcp 1.x: hints.readOnlyHint
# On mcp 2.x: hints.read_only_hint
print(hints.maxResultSizeChars)  # same on both
```

Her second assertion reads `.maxResultSizeChars`, the number of characters of a text result that Claude Code keeps inline. That attribute works on both `mcp` versions. Its typed field requires Python Agent SDK 0.2.140 or later.